**Q: How do I stop a teammate from accidentally adding code that edits earlier messages and wipes out Claude's reasoning?**

Catch it in CI. Claude API models with preserved thinking, Claude Fable 5.1 among them, require the prefix (the system prompt, tools and messages before a thinking block) to match what produced that block. Setting `prefix_mismatch_behavior` to `"error"` makes any mismatch fail the request, which is what a build check needs. Keep one multi-turn capture for each traffic class, meaning each distinct kind of conversation your product sends, and replay it with `"error"`. A newly introduced prefix edit, such as a re-rendered system prompt or a trimmed tool result, then fails the build.